Each request in a Claude API batch is single-shot, so a tool loop (repeated rounds of calling a tool and passing back its result) cannot run in the middle of a batch. A workaround is sometimes possible. If the inputs that the loop would have collected can be pre-fetched up front, the loop can be flattened into one batchable request.